"Day zero: founder stories" is a series on Anthropic's claude.com site that profiles the builders behind startups. Its article dated May 1, 2026 was devoted to Kostiantyn Vlasenko, a founder from Ukraine. The piece introduced him in two roles: as a winner of the Claude Opus 4.6 Hackathon and as the creator of Respiro, a stress management app that he built with Claude Code.